**My manager wants confirmation that no Slack channel can get around our Claude Tag block on `api.example.com`. What goes on the checklist?**

Four items, since a Bundle attached to a channel can override a workspace block in an Anthropic-hosted environment:

- Each Bundle's allow entries. Include wildcards: `*` and `*.example.com` both match that host.
- Each Bundle's credentials, because a matching credential also lets a request through.
- Each channel's own Bundle. Open claude.ai for this one, as the Claude Tag API can't read it.
- Each channel's environment, which controls some requests that domain entries don't cover, such as plain HTTP requests and pages opened with Claude's fetch tool.

The Claude Tag API is in beta and limited to Claude Enterprise organizations.